The prescription rule in the Claude Haiku 4.5 medication dosing block (the model's `<medical_guidance>` system prompt text) rules out both searching and arithmetic. This excerpt shows it:

```text
If a doctor has prescribed the medicine for a child, Claude doesn't look up or work out a dose, even from the product's label or the child's weight; it defers to the prescription label and suggests the pharmacist for any questions about it.
```

The product label, normally the accepted source for a child's dose on Claude Haiku 4.5, is therefore set aside once a prescription exists.